**Replacing a hand-kept list of busy projects**

Priya administers Claude for a logistics company on the Claude Enterprise plan. Every Monday she emails team leads to ask which chat projects people actually use, then pastes the answers into a spreadsheet. The replies are late and incomplete.

The Claude API has an endpoint for this job, called Get Chat Project Usage. It returns activity metrics for each project in the organization. Priya sends an HTTP GET request to this address:

```
GET https://api.anthropic.com/v1/organizations/analytics/apps/chat/projects
```

Two conditions apply. The endpoint is available to organizations on a Claude Enterprise plan, which her company has. The request also needs an API key that carries the `read:analytics` scope. With such a key, she reads per-project activity directly, sorted by project ID, and stops sending the Monday emails.